**Incident review (example): a batch job that stalled, then reported success too soon**

**System.** A client used Claude Managed Agents (beta) with dynamic workflows, in which the agent starts workflow runs, to summarize several hundred documents.

**First failure: the stall.** One MCP tool was set to `always_ask`. A thread called it, and the client had no code for calls that pause for confirmation. Such a call, like one under `auto` with no determination, waits indefinitely. A proposed patch approved every paused call and was rejected, because it would have made `always_ask` behave as always allow. The accepted fix answers each `agent.tool_use`, `agent.mcp_tool_use` or `agent.custom_tool_use` whose `evaluated_permission` is `ask`, and denies it when nobody is attending.

**Second failure: false success.** The client exited at the first `session.status_idle` after its last run ended. That idle had stop reason `retries_exhausted`, meaning the agent had given up on an error. Like `requires_action` and `budget_reached`, it reveals nothing about whether the agent has read the run's *ending notice*, the message the server sends the agent once a run ends. It may arrive on either side of that reading.

**Corrected behavior.**
- The stream is opened before the `user.message` is sent.
- A run is tracked from `workflow_run.created` until `workflow_run.status_ended`, and `workflow_run.error` leaves it open.
- The loop stops only at an `end_turn` idle with no run open, or when the session terminates, and waits through every other idle.
- `budget_reached` has its own handler in the client.
- On `retries_exhausted`, the client watches for the session to go `running` unprompted, and then waits for the next idle. If that doesn't happen, it records a failed agent turn and either sends a `user.message` to let the agent continue or reads results from each run's `workflow_run.status_ended`.